To keep bills under control, the author of a unit-test generator ends each prompt with a line telling the model how large its allowance is and how much remains. He set the number generously so that jobs would not be cut short.

On Claude Fable 5.2, the size of a token budget shown to the model changes how much it spends. Anthropic tested this on coding tasks at `high` and `xhigh` effort, the setting that controls how much the model thinks and how many tokens it uses. Removing a large budget lowered cost, and performance was equivalent. The developer should run his own tasks without the line and compare the results.

The finding covers only budget text written into the prompt. Task budgets in the Claude API are a separate beta feature, and the testing didn't cover them.